**Q: I want to keep cookies from reaching a process sandboxed with srt. If I list `set-cookie` once in lowercase, will that also catch `Set-Cookie` or an odd spelling like `set_cookie`?**

Yes. The Anthropic Sandbox Runtime (srt) has a `network.stripResponseHeaders` setting that lists response headers never passed back to the sandboxed client. Names are matched case-insensitively, with `-`, `_` and `.` folded, so one entry covers those variants:

```json
"stripResponseHeaders": ["set-cookie"]
```

The setting is one of srt's request-rewriting options, which go with the `network.filterRequest` callback that library consumers set. Those options are read when the proxy starts, and `updateConfig` does not change them, so have the list in place before starting the proxy.